**Q: So we deploy to dev, staging and prod, each with its own config file, and I'd love one Claude Code plugin command that picks the right file from whatever I type after it. Doable?**

It is, with the environment-aware pattern from the command-development reference in Anthropic's plugin-dev plugin, which recommends it for commands that behave differently per environment. The first argument, `$1`, goes into the configuration path under `${CLAUDE_PLUGIN_ROOT}`, the variable that resolves to the plugin directory. Passing `staging` therefore points the file reference at `config/staging.json`. The `argument-hint` field lists the expected values:

```markdown
---
description: Deploy based on environment
argument-hint: [dev|staging|prod]
---

Environment config: @${CLAUDE_PLUGIN_ROOT}/config/$1.json

Environment check: !`echo "Deploying to: $1"`

Deploy application using $1 environment configuration.
Verify deployment and run smoke tests.
```